**How do I plug my own HTTP client into the Anthropic SDK?**

*Our services span several languages and we'd like each to use its own HTTP client for Claude API calls. What's the setting called?*

You supply the replacement at the moment you create the SDK client, and the name depends on the language:

| SDK | Setting |
| --- | --- |
| Python | `http_client` |
| TypeScript | `fetch` |
| C# | `HttpClient` |
| Go | `option.WithHTTPClient()` |
| Java | `ClientOptions.builder().httpClient()` |
| PHP | `requestOptions: ['transporter' => $httpClient]` |

The Ruby SDK is the exception: there, `Anthropic::Client.new` accepts a `proxy` option instead. Swapping the HTTP client leaves any SDK middleware in place. Middleware is the code you register to run around requests, and its "before" code still executes ahead of your HTTP client.